Rule 2 of a measured latency search for a Claude API workload records what clears the quality bar. The bar is either the user's choice or the default, and it is written with its number and a test. One such test asks that the lower end of the interval over tasks be at or above the bar. Its role has a firm boundary: the bar determines which configurations (combinations of model, effort and thinking) are kept, and it never determines which ones are tested on the eval.